Some of Tomás's test questions for a legal research tool need two or three passages to answer. His home-made yes/no scoring treats finding one of three passages the same as finding all three.

The Python function `evaluate_retrieval` in the Claude Cookbook contextual retrieval guide (September 13, 2024) gives partial credit. Each query lists its "golden chunks", the passages that should be retrieved. The query's score is the number of golden chunks found in the top k results divided by the number of golden chunks. Scores are averaged over all queries and multiplied by 100 to give the Pass@k rate:

```python
query_score = chunks_found / len(golden_contents)
total_score += query_score

# after the loop over queries
average_score = total_score / total_queries
pass_at_n = average_score * 100
```

For Tomás, one passage out of three contributes a third of a point. A query with no golden contents prints a warning and adds nothing, but it still counts in `total_queries`.